# Design note: real inputs in a Claude benchmark skill

## Background

The Claude Academy course "AI Fluency for Scientists (beta)" sets three learning goals. Learners find out how to get help analyzing sensitive data without sharing it, how to request answers they can check because code, assumptions and sources are shown, and how to delegate an entire workflow and test whether its result deserves trust. The course also has them build a five-item personal benchmark, in which each item is an input plus a statement of what a passing answer looks like.

## How the benchmark is stored

Claude saves the benchmark as a skill. From then on, the phrase "run my benchmark" works in any chat: Claude responds to the five items, grades every response and presents a pass-or-fail table with a reason for each grade.

## The choice: made-up or real inputs

Claude's first draft uses made-up inputs, and swapping in real ones is optional.

- **Benefit.** Material from your own work makes the results more meaningful.
- **Scope.** You may replace a single input or all five.
- **Method.** Paste the real input as text in the same chat, and have Claude update the passing answer to match.
- **Constraint.** Whatever you paste is saved in the skill, so use only material that your data-sharing rules allow.

The course supplies this prompt for each swap:

```text
Replace the input for item [the item number] with this real one, and update what a passing answer looks like:

[your real input, pasted as text]
```

Where your rules don't permit real material for an item, leave its made-up input in place.